**Q: First day with the Zoom Video SDK UI Toolkit and I'd love to know what usually goes wrong before I hit it. Is there a list somewhere?**

There is. The ui-toolkit skill of the partner-built Zoom plugin in Anthropic's knowledge-work-plugins repository names five common problems with the Zoom Video SDK UI Toolkit: the React 18 peer dependency error, an invalid JWT token, CSS not loading, components not showing, and session join failures. For these it points to the file `troubleshooting/common-issues.md`. The skill adds that when a session does not join, JWT authentication is the most common issue, and it suggests starting with the preflight checks in its 5-Minute Runbook, `RUNBOOK.md`.